Docker Compose installs of a Claude Enterprise MCP tunnel swap out a leaked connect token in three steps, all run from the install's deployment directory. First, the engineer writes the new token, which an Owner created in claude.ai, to `data/connect-token`. Second, the engineer force-recreates the `tunnel-client` service. Third comes a look at that service's log, which should show `relay authenticated` and no `at capacity` line. The commands for the second and third steps are:

```bash
docker compose up -d --force-recreate --no-deps tunnel-client
docker compose logs tunnel-client
```